**The stream started, then went quiet: guarding against it in PHP**

Once a `createStream()` response has begun, the ordinary timeout has done its work, and a pause partway through is not limited by it. To bound that pause with the Claude API PHP SDK, add one more setting to the Guzzle client (`GuzzleHttp\Client` imported as `GuzzleClient`): `'read_timeout'`.

```php
'streamingTransporter' => new GuzzleClient([
    'timeout' => 5.0,
    'stream' => true,
    'read_timeout' => 20.0,
])
```

Error handling should account for where the failure comes from: the HTTP client raises it, and the SDK does not.